A routine that is scheduled exactly on the hour in Claude Code's cloud sessions can start several minutes late. With release 2.1.283 on September 25, 2026, that caveat was shown as a note, and the suggested time moved away from the top of the hour. The default for new routine schedules became a few minutes past the hour.